A large drop in Claude API spend is not enough to call a change an optimization. If the cheaper configuration gets even a few answers wrong and falls below the product's quality bar, the Claude Cookbook's cost optimization guide (August 9, 2026) rejects it. Its decomposed claims agent illustrates the case: about $0.0188 per task in the saved run, but one routine insurance claim wrongly denied in both trials. Detecting this cheap-and-slightly-wrong failure mode is the purpose of the eval, the scored test set built before any cost lever is applied.